A name like `server_1` showing up in Claude Code after a Claude Desktop import signals a collision: an MCP (Model Context Protocol) server with that name was already configured, so the incoming one got a number appended. Without a collision, an imported server is known by exactly the name it had in Claude Desktop, provided the name sticks to letters, numbers, hyphens, and underscores. Both naming behaviors belong to the import command, available on macOS and Windows Subsystem for Linux only:

```bash
claude mcp add-from-claude-desktop
```